Clearing a backlog and answering residents the same day are the aims Anthropic gives for one government use of Claude. Residents asking about housing support, health coverage, or food assistance get plain-language replies from an assistant at any hour. A caseworker takes over whenever eligibility must be decided or a case is incomplete. Anthropic titles this resident-services use case "Serve residents faster."